The maintainer of a retailer's aging inventory system has been asked to move it to a current platform. Earlier estimates ran to years, and the old code holds pricing rules that must survive the move.

Anthropic's article "How to scale agentic coding across your engineering organization" lists this kind of work, legacy system modernization, among the common applications of agentic coding tools. These tools understand broader context than basic code completion and handle multi-step tasks. The article says development teams use them to help migrate older codebases to current platforms, and that projects that might have taken years can move faster.

The claim comes with a condition that applies directly to those pricing rules. Such projects, the article says, still require careful oversight and testing to preserve business logic correctly, so the maintainer's schedule needs room for both.